**Our `mcp-proxy` log shows a `421` on a Claude Enterprise MCP tunnel request. I figured that's a TLS handshake failure with Anthropic. Correct?**

It isn't. `421` and redirects fall under the proxy errors, which belong to the step where the proxy routes a request to your MCP server. A failed TLS handshake between Anthropic and the proxy has its own messages in the proxy log: `tls handshake failed` or `refused inner TLS handshake`.

There's also a third possibility to know about. When the logs show nothing for the request, run the organization, certificate, and route checks from the troubleshooting case for a connector that fails to add or shows no tools. Research preview tunnels need release 3.0.0 or later for these steps.